Claude Enterprise has its own zero data retention (ZDR) offering for Claude Code, named ZDR for Claude Code on Claude Enterprise. It is distinct from the Legacy ZDR arrangement for the Claude API and covers an organization once Anthropic has enabled it there. The list of features it disables and the steps for requesting enablement are at `https://code.claude.com/docs/en/zero-data-retention`. If metrics logging is enabled in Claude Code, productivity data such as usage statistics is exempt and may be retained.